You configured Claude Platform on AWS in Anthropic's `ant` CLI (1.42.0 or later; `ant apply` needs a newer release), but `ant auth status` names a different credential as active. Something with higher precedence is still present. Look for a Google Cloud variable (`ANTHROPIC_GOOGLE_CLOUD_LOCATION`, `ANTHROPIC_GOOGLE_CLOUD_PROJECT` or `ANTHROPIC_GOOGLE_CLOUD_WORKSPACE_ID`), any federation variable, or a `--profile` flag on the command. Check also for `ANTHROPIC_PROFILE`, `ANTHROPIC_AUTH_TOKEN` and `ANTHROPIC_API_KEY`. Each of these wins over the AWS settings and has to be removed before AWS becomes the active credential.